**Separating personal plugins from organization plugins in an inventory**

An inventory from the Claude Enterprise Plugins API mixes plugins from the organization's marketplaces with plugins from members' personal marketplaces. The personal ones have no organization-wide installation value, so they show `null` in `organization_installation_preference` and in `organization_installation_preference_inherited`. On organization plugins, those fields give the organization-wide setting and whether the marketplace's default supplies it. The field that states which kind a plugin is, `owner`, reads `{"type": "user", "user_id": "user_..."}` for a member's plugin and `{"type": "organization"}` for the organization's.